**2,970 tokens to request a team's expenses**

A total of 2,970 tokens was recorded for the step in which claude-sonnet-4-6 asked for the Q3 expenses of eight engineers. Input accounted for 2,473 of them, and the output, one sentence of text plus eight tool requests, took 497. The figures describe a single Claude API response in one recorded run and cover asking for the data, not reading it. They belong to the second response of the traditional tool-calling baseline in the Claude Cookbook tutorial on Programmatic Tool Calling, published November 24, 2025, the one containing the eight `get_expenses` calls.